The `organization_id` query parameter names the organization whose Access Transparency transparency log (beta) a Compliance API request reads; each request covers exactly one log. An organization-level key may omit it, and if the key supplies it, the value has to be the key's own organization. A parent-organization-level key must include it on every request and name a single child organization. Two formats are accepted: the tagged ID that starts with `org_...` and the organization UUID.